**Why an Admin or Owner may not receive a grant**

In Claude Enterprise, Anthropic-issued grants reach members through custom roles, and those roles do not apply to everyone. An Owner or Admin who stays on the built-in role falls outside custom roles, so a grant added to such a role does not reach that person through it. The place to check is the Members page: each person who should get access must have the role type "Custom" there.